Jamal manages support tooling for a product built on the Claude API. When action is taken against one of the user profiles in his organization, he wants a ticket to open for the support team, and to close once the matter is settled.

The Claude API's beta webhooks report both ends of an enforcement action on a user profile. `BetaWebhookUserProfileEnforcementActionOpenedEventData` has the `type` value `user_profile.enforcement_action_opened`, and `BetaWebhookUserProfileEnforcementActionResolvedEventData` has `user_profile.enforcement_action_resolved`.

Their fields are `type`, `enforcement_action_id` (an `enac_...` ID for the action that was opened or resolved), `user_profile_id` (the profile that the action is on), `organization_id` and the deprecated `id`. Jamal keys each ticket on `enforcement_action_id` and attaches it to the customer record through `user_profile_id`. These two types carry no `workspace_id`, so his ticket schema has to leave that column optional.